**Q: I'm parsing a `BetaManagedAgentsBedrockSessionThreadAgent` and can't find the multiagent roster on it. Is my response missing data?**

Nothing is missing, because that type does not repeat the roster. In Claude Managed Agents on Amazon Bedrock (beta), `BetaManagedAgentsBedrockSessionThreadAgent` is the resolved agent definition for a single `session_thread`. It is a snapshot of the agent at thread creation time, and its `version` field gives the agent version that the snapshot was taken from.

The snapshot carries `id`, `name`, `description`, `model`, `system`, `mcp_servers`, `skills`, `tools` and `version`. For the roster, which lists the agents that a coordinator may spawn as session threads, read the session's own `agent` field, where `multiagent` holds the coordinator's `agents` array.